When a Zscaler Client Connector (ZCC) user needs a One-Time Logout Password (OTP), an admin can begin with either an email or a device name as the user identifier. The Zscaler plugin for Claude guides the admin through looking up the device, confirming, and retrieving the OTP, in that order. The plugin skill responsible for this walkthrough is `zcc-generate-logout-otp`.